November 2026 spend for a Claude Enterprise organization, listed by claude.ai project and by a tag whose key is `client_matter`, takes a pair of dates and two group-by values. Only the bracketed key is your own; `claude_project` stays as written.

```python
import anthropic

client = anthropic.Anthropic()

rows = client.beta.organization.analytics.cost.list(
    starting_at="2026-11-01T00:00:00Z",
    ending_at="2026-12-01T00:00:00Z",
    group_by=["claude_project_id", "tags.claude_project[client_matter]"],
    limit=1000,
)

for row in rows:
    print(row.group.claude_project_id, row.cost.amount)
```

The Python client picks up the Analytics API key from `ANTHROPIC_API_KEY`. The method, `client.beta.organization.analytics.cost.list`, calls the Usage and Cost Analytics API, where reporting by project and project tag is in beta.